A paralegal has a folder of agreements for one client and a partner who wants a single overview by the afternoon. Until now she has summarized each file by hand and stitched her notes together. Meta-summarization with Claude, shown in Python in the Claude Cookbook guide "Summarization with Claude" (published August 7, 2024), automates that pattern. The text is broken into smaller, manageable chunks, each chunk is summarized separately, and the chunk summaries are then combined into one overall summary, the meta-summary. The technique suits many related documents, such as several for the same client, and also a single very long document. The splitting step is a short function:

```python
def chunk_text(text, chunk_size=2000):
    return [text[i : i + chunk_size] for i in range(0, len(text), chunk_size)]
```

In the guide's example, `claude-haiku-5-5` summarizes each chunk and `claude-sonnet-5-5` writes the combined summary.